**Q: Beyond our accounting ledger, what can the report-builder skill in Anthropic's Small Business plugin pull from? I've heard Expensify is read-only there, so tell me if that's wrong.**

A: You heard right: in this skill Expensify is read-only search, and both Expensify and Ramp are read sources. Besides the ledger, report-builder draws on these tools:

- **HubSpot** supplies deals, stages, owners, close dates, and pipeline value.
- **PayPal, Square, and Stripe** supply settlements, fees, refunds, and transaction detail.
- **Shopify** supplies orders, SKU-level revenue (revenue per stock-keeping unit), and fulfillment status.
- **Ramp and Expensify** supply card spend and expense detail.

The skill tries these sources simultaneously with the ledger, in one parallel batch of calls.